`core.excludesFile`, a key in your global git config, decides where Claude Code records the ignore pattern `**/.claude/settings.local.json`, which keeps your personal project settings out of commits. When the key is set to an absolute path or a path starting with `~`, Claude Code adds the pattern to that file. In any other case it uses `$XDG_CONFIG_HOME/git/ignore`, and when `XDG_CONFIG_HOME` is unset it uses `~/.config/git/ignore`.